Every Monday a data engineer at an online retailer pulls a report of his organization's usage into a dashboard. After a busy week the job breaks: the request that used to succeed now returns HTTP status 400.

The Claude API's beta Organization API gives the reason in the error code `report_page_too_large`. The requested page of the report has more usage than one page can hold. The problem is the size of that single page, and the remedy is to send a lower `limit` and page through the rest.

He reduces the `limit` in his request and has the job fetch the remaining pages in turn. He also adds a check for `error_code: "report_page_too_large"`, which appears in the `BetaReportPageTooLargeErrorDetails` object, so that the job can retry with a smaller `limit` if it happens again.